The Compliance API's Security posture endpoint runs a new evaluation of every control each time it is called. The Security posture page does likewise on each load. Because these are separate evaluations, their figures can differ: a setting may change between the request and the page load, or a setting may fail to be read for one of them and be read normally for the other.